A freelance contractor is adding frame capture to a client's Windows app built on the Zoom Video SDK. He knows that he must pass some object when subscribing to a video stream, but not what that object has to look like.

The `RawVideoCapture` class in the partner-built Zoom plugin's Raw Video Capture example (Anthropic's knowledge-work-plugins repository) shows the shape. The object is a delegate, a class whose methods the SDK calls. It inherits from `IZoomVideoSDKRawDataPipeDelegate` and overrides two methods, one for each incoming frame and one for status changes. The header includes two SDK files and uses a namespace macro.

```cpp
#include "zoom_video_sdk_interface.h"
#include "zoom_sdk_raw_data_def.h"

USING_ZOOM_VIDEO_SDK_NAMESPACE

class RawVideoCapture : public IZoomVideoSDKRawDataPipeDelegate {
public:
    void onRawDataFrameReceived(YUVRawDataI420* data) override;
    void onRawDataStatusChanged(RawDataStatus status) override;
};
```